**How high was the drone flying?**

A roofing contractor's survey tool sends drone photos to Claude Opus 5.6 and asks for a description of visible damage. The drone writes its altitude into each file, so Pavel's prompt says "use the altitude stored in this photo." The value never shows up in the replies.

Claude does not parse or receive any metadata from images passed to it, and that holds for Claude Opus 5.6. Anything embedded in the file has to be read by Pavel's own code and supplied as text. In this Python SDK call to the Messages API, `photo_b64` is the base64-encoded JPEG and `altitude_m` is the value his code extracted:

```python
import anthropic

client = anthropic.Anthropic()
message = client.messages.create(
    model="claude-opus-5-6",
    max_tokens=1024,
    messages=[{
        "role": "user",
        "content": [
            {"type": "image", "source": {
                "type": "base64", "media_type": "image/jpeg", "data": photo_b64}},
            {"type": "text",
             "text": f"Taken from {altitude_m} m. Describe any roof damage."},
        ],
    }],
)
```